The claude-md-improver skill's update guidelines, published in Anthropic's claude-plugins-official repository, recommend that a CLAUDE.md file include gotchas and non-obvious patterns, meaning project behaviors that are easy to trip over. The justification given is that such notes prevent repeating debugging sessions. Their illustrative entry looks like this:

```markdown
## Gotchas

- Tests must run sequentially (`--runInBand`) due to shared DB state
- `yarn.lock` is authoritative; delete `node_modules` if deps mismatch
```

These lines are examples of the style, drawn from a hypothetical project.